An `org_...` value and a UUID such as `5b236db4-3fb4-4bf3-a560-b5e266038a15` can name the same organization in an Access Transparency event from the Compliance API Activity Feed. The tagged form is `organization_id`, and the UUID form is `organization_uuid`. Workspace ownership of the content that Anthropic personnel viewed is not always filled in. One workspace field on the `anthropic_access` activity may be null, and that is `workspace_id`. The other drops out unless the access was scoped to a workspace, and that is `workspace_uuid`.